A marina-management software team checked the dates and the hash on its new server certificate, found them good, and never looked at the root that signed it. That root is years old and was signed with SHA-1. Claude is supposed to reach the berth-booking tools with this pair.

An MCP tunnel in Claude Enterprise applies the same two baseline rules to both certificates. Your own certificate authority (CA) certificate must be within its validity period and use a signature of SHA-256 or stronger, and any server certificate that you issue must do likewise. A good server certificate does not excuse a weak or expired root, or the reverse.

The team replaces the root and issues a server certificate from the new one. With the **Your own CA** option, the CA also needs more than 90 days of validity left.